A session whose requests are signed with a proxy's AWS role can, by default, use that role's permissions on the hosts the role's entry lists. For that reason, rights to run code, deploy code, or manage VMs stay out of the policy for every account holding a runner, the orchestrator, the proxy itself, its identity, or its secrets. This is the compute limit for the AWS identity of the self-hosted Agent Proxy in Claude Code, and it sits under a wider rule: the identity gets the permissions that sessions' calls require and no more.